Projects are a Claude feature for organizing work. Each project is a dedicated workspace that offers three things: persistent knowledge, custom instructions, and team collaboration. Persistent knowledge stays with the project, custom instructions are directions that the user writes for Claude, and team collaboration lets colleagues work together. Projects sit alongside artifacts and Skills among the ways to organize work in Claude.